Both the SDK binaries and the config file are copied into the output folder of a Zoom Video SDK for Windows project in the setup from the Zoom plugin's Build Errors Guide. The command `xcopy /Y /D "$(SolutionDir)SDK\bin\*.*" "$(OutDir)"` handles the contents of `SDK\bin`, and `xcopy /Y /D "$(ProjectDir)config.json" "$(OutDir)"` handles `config.json`. In Visual Studio, the two lines belong in the field Build Events → Post-Build Event → Command Line.